**Q: My MCP app needs to talk to three servers. Can I make one client and point it at all of them?**

No. In the Model Context Protocol (MCP), each client handles one direct communication with one server, so three servers means three clients.

An MCP client is a protocol-level component. The host application, which is the program that users interact with, instantiates a client to communicate with a particular MCP server. If your app connects to a flight server, a hotel server and a calendar server, it creates one client for each. Your app plays the host role in that arrangement and coordinates the three clients, while each client looks after the connection to its own server.